**`PermissionDenied`**

`PermissionDenied` is a Claude Code hook event that fires when auto mode denies a tool call. It covers denials that come with a verdict from the classifier and denials that come without one. A hook on this event can return JSON with `hookSpecificOutput.retry: true`, which tells the model it may retry the denied tool call. There is one exception: when the classifier produced no verdict, Claude Code ignores `retry`.